The CA extension requirements for a Claude Enterprise MCP tunnel cover three extensions on your own certificate authority (CA) certificate, each with a different test. `BasicConstraints` must say `CA:TRUE` and be marked critical. `KeyUsage` must have `keyCertSign` among its values. `SubjectKeyIdentifier` must be present. A successful upload doesn't prove that the CA meets every requirement, so also check any server certificate that you issue from it.